**If I tell the AI to buy a domain via MuuMuu Domain, does my card get charged in the chat?**

It does not. When you start a domain purchase through GMO Pepabo's MuuMuu Domain connector, which links an AI conversation to the Muumuu Domain registration service, the connector returns a secure checkout link. You follow that link and finish the checkout yourself on muumuu-domain.com, with 3-D Secure, the card authentication step, as part of the payment. GMO Pepabo states the consequence directly: "no card is charged from the conversation." The conversation gets the purchase started, and the payment happens on the Muumuu Domain site when you complete it there.